**Can the Compliance API activity feed show what a user's updated instructions or preferences say?**

The activity feed at `GET /v1/compliance/activities` shows that such an edit happened and leaves out its content. When a user updates their conversation preferences, their Cowork global instructions or their instructions for PR Steward (which lets Claude look after their pull requests), the resulting `claude_user_settings_updated` activity gives neither the old nor the new value. Its `updates` entry consists of a `type` field alone, set to `conversation_preferences`, `cowork_global_instructions` or `claude_code_pr_steward_instructions`.